**Q: Is it true that a senior Spotify engineering leader stopped using an IDE?**

Yes. Niklas Gustavsson, Spotify's Chief Architect and VP of Engineering, said on Office Hours with Boris Cherny that he had dropped the IDE (integrated development environment): "I found myself not using an IDE anymore. The way that I was working had completely changed. A change that I had not seen in the 30 years that I've been doing this type of work." According to the same episode, Spotify employees can describe an idea and have Claude build a working prototype in an hour or two.